The founder of a two-person web design studio wants a table of open deals showing the client company, stage, value and expected close date. His partner asks what those columns are called inside their CRM.

Anthropic's Small Business plugin answers in the field mapping of `crm-of-record.md`. HubSpot Deals use `dealname`, `dealstage`, `amount` and `closedate`. Salesforce keeps deals in the `Opportunity` object, with `Name`, `StageName`, `Amount`, `CloseDate`, `NextStep` and `IsClosed`. Zoho CRM Deals use `Deal_Name`, `Stage`, `Amount` and `Closing_Date`.

The client company column is found differently in each. HubSpot uses the associated company. Salesforce follows `AccountId` → `Account.Name`. Zoho CRM has `Account_Name`, which is a lookup, so the skill reads `.name` from it to get the company's name. On Zoho, the studio's table would draw on `Account_Name`'s `.name`, `Stage`, `Amount` and `Closing_Date`.